Say a developer is building a tool for people who research legal documents and who need the key information drawn out of them. Claude can summarize those documents, which extracts that information and speeds up the research. Anthropic has written an in-depth production guide on building this use case with Claude, and it is the legal summarization guide.